**If I pull up last week's prompt from Claude Code's command history, and it had a collapsed paste in it, does resubmitting send the real content? I figured pastes die with the session.**

They outlive it. Claude Code stores the content behind every `[Pasted text #N]` placeholder, the label it shows for a long paste, under `~/.claude/paste-cache/`. Recall the prompt from command history, resubmit it, and the full pasted content goes out again, even in a later session.

The cache isn't permanent. Files older than the `cleanupPeriodDays` setting get deleted, so a recalled prompt may point to text that no longer exists. Claude Code then shows a notification naming the missing paste.